`tool_use.input` for the Claude API's bash tool (`bash_20250124`) holds one of two shapes:

```json
{"command": "<string>"}
```

```json
{"restart": true}
```

The application's handler, the code that executes tool calls, should look for `restart` first. When it is present, the handler resets the shell session and returns a confirmation string. In the other case, the handler runs the value of `command` and returns stdout and stderr combined.